At Raúl's company, Claude Code sends model traffic to an internal address. He is about to scan a repository from his Linux terminal, and `/status` in Claude Code lists a row labeled `Anthropic base URL`.

When a base URL row appears, the Claude Security plugin's `claude-security` command has to be given that URL along with the provider:

```bash
claude-security --provider anthropic --model-base-url https://models.example.com
```

Passing a base URL means his credential can travel to that host. For an `Anthropic base URL`, Raúl therefore exports a credential issued by the host itself before running the command. A bearer token goes in `ANTHROPIC_AUTH_TOKEN`, and an API key goes in `ANTHROPIC_API_KEY`.

The command may refuse the URL. If it does, Raúl runs the plugin's scan in a Claude Code session.